**Mem in the Claude Marketplace**

Mem is a notebook product listed in the Claude Marketplace, and its listing introduces it with the line "The AI notebook for everything on your mind." The listing calls the notes a person keeps in Mem a knowledge base, and it says that connecting this knowledge base gives Claude the full context of the user's "second brain."

Once Mem is connected, the user works with the notebook by asking Claude. According to the listing, five kinds of request are possible. Claude can search the AI notebook for context. It can capture ideas and recall them. It can save a chat into a new note. It can edit and update living docs. It can also organize the user's AI workspace. Some of these requests draw material out of Mem, such as searching and recalling, while others put material into it or change it, such as saving a chat or updating a doc.

The listing also names the kinds of work it suggests Mem for. The first is synthesizing meeting notes and pulling action items from them. The others are deep research, personal knowledge management (abbreviated PKM), knowledge repository building, task management, prioritization, and content development.